**Can a repo's settings point Claude Code at a different config or temp directory? I'd like to commit `CLAUDE_CONFIG_DIR` and `TMPDIR` for the whole team.**

No. The `env` block in project settings (`.claude/settings.json`) and local settings (`.claude/settings.local.json`) can't set variables that choose where Claude Code stores or writes its own files. That covers `CLAUDE_CONFIG_DIR`, `CLAUDE_CODE_TMPDIR`, and operating-system directory variables such as `HOME`, `TMPDIR`, `TMP`, `TEMP`, and the `XDG_*` family.

Windows has a parallel restriction on variables that pick the programs and machine-wide configuration for the processes Claude Code starts. Examples are `SystemRoot`, `ComSpec`, `ProgramData`, `LOCALAPPDATA`, `PATHEXT`, `PSModulePath`, and the `ProgramFiles` family.

Claude Code drops these from project and local files and logs a warning visible with `claude --debug`. Use the shell, user settings, or managed settings instead.